Email addresses are all that the legal hold notice gives a dental supply company's developer, who must export those employees' claude.ai chats in the order they were started. The people named on a hold are called custodians, and the Compliance API chat list for Claude Enterprise organizations filters them by user ID.

Get the IDs from List organization users, then pass 1–10 of them as `user_ids[]`. Results come sorted by `created_at`.

```bash
curl --fail-with-body -sS -G \
  "https://api.anthropic.com/v1/compliance/apps/chats" \
  -H "x-api-key: $ANTHROPIC_COMPLIANCE_ACCESS_KEY" \
  -H "anthropic-version: 2026-10-21" \
  --data-urlencode "user_ids[]=user_01WxYzAbCdEfGhJkMnPqRsTu" \
  --data-urlencode "created_at.gte=2025-06-01T00:00:00Z"
```

Tracking later activity takes a different query. Adding `order_by=updated_at` here returns a 400 error, and pairing `user_ids[]` with an `updated_at.*` bound is deprecated and rejected after September 22, 2026. Run the organization-wide `order_by=updated_at` walk without `user_ids[]` and pick out the custodians' chats from its results.